**Got a message with `"content": []` from the Compliance API local session endpoint. How do I tell why?**

Read `provenance.reason`. In transcripts of local sessions (run on users' machines, Claude Enterprise only), a message whose content cannot be returned has a `provenance.type` of `content_unavailable` and an empty `content` array. The reason is one of these:

- `not_captured`: no content is available for the turn.
- `client_aborted`: the client disconnected or canceled before the response completed.
- `cmek_key_revoked`: reserved for an unavailable customer-managed key, and not currently returned.
- `retention_elapsed`: the content aged past retention.
- `oversize`: this one message exceeded the per-message size bound. The message still appears in the transcript, just without content.

Tolerate reasons outside this list too.